Whether a Zoom Meeting SDK signature in an Unreal integration is for an attendee or a host is expressed as a number: `0` for an attendee, `1` for a host. The choice comes from the app's own business logic, whereas the signing credentials come from Zoom Marketplace. The required environment variable for this role is `ZOOM_ROLE`, as named in the Unreal reference of the partner-built Zoom plugin (anthropics/knowledge-work-plugins on GitHub).